Suppose a Message Batch sent to the Claude API holds three requests. When you download its `.jsonl` results with the Retrieve Message Batch results endpoint, the result for the third request could come before the result for the first, since results may be given out of request order. Code that pairs line one with request one can attach an answer to the wrong input. The reliable way to pair them is the identifier included on every result line, the `custom_id` field.